**Q: We log the init message from the Claude Agent SDK, and several MCP servers show `pending`. Is there a way to hold startup until the whole set has had a chance to connect?**

Set `MCP_CONNECTION_NONBLOCKING` to `0`. Startup itself then waits for the whole MCP connection batch before Claude Code sends the init message, which is the `system` message that reports each server's status.

That wait is capped at 5 seconds by default. To change the cap, set `MCP_CONNECT_TIMEOUT_MS` to a value in milliseconds; `10000` would allow 10 seconds.

Reaching the cap doesn't drop a slow server. Any server still pending at that point keeps connecting in the background, so your log can still show `pending` for one that takes longer than the cap.